A password request that comes by email, text message, link, or any website besides claude.ai is not legitimate, even when it resembles Anthropic's agent. That is Anthropic's warning to users, given because password prompts can be imitated. The real prompt meets two conditions: it shows up within the Claude app, and it does so in the course of a login the user requested. That real prompt is the Claude Duet sign-in form.